**Q: I've always started monthly financial summaries with a paragraph of background before any figures. Is that how the month-end-prep example in Anthropic's Small Business plugin does it too?**

No, it does the opposite. The plugin's worked profit-and-loss (P&L) narrative example lists, first among the things that make the narrative work, that it "Opens with the headline number, not a preamble." In the sample, written for a candle business reviewing March 2024, the opening line is in bold and states net income of USD 4,150 and a 34% rise from February. The explanation of revenue, gross margin and expenses comes only after the owner has seen that result.